Token Weather, a mod for Claude Code, displays both a percentage and a small chart of the last 12 turns drawn with block characters. The two use different scales. The chart's bars are relative: they are sized against the fullest turn currently shown, which lets growth in context use show even when the window is mostly empty. The percentage is the absolute figure for how much of the context window is used.